**Q: I'm sketching a Claude Managed Agents agent that posts to Slack and updates Linear. When do API tokens come into it? I'd like to avoid surprises on launch day.**

At session setup, but note them now. For third-party services such as GitHub, Linear or Slack, the suggested connection in Claude Managed Agents is an MCP server, and each MCP server implies a credential. Your design has two servers, so write down two credentials as you draft the agent config. For Linear MCP, that is a Linear API token, needed at kickoff.

Collection waits until the config is settled. At session setup you use a vault (an existing one, or a new one from `vaults.create()`) and call `vaults.credentials.create()` for each MCP server that the agent declares.